**Q: The Console is asking me for client authentication while I create my Linked billing app, but our identity provider config isn't ready. Do I have to abandon the dialog?**

No, you can defer it. While creating an OAuth app for Linked billing (in beta on the Claude API, letting customers pay through their own Claude organization), click **Skip for now** when the dialog asks for client authentication. The **API authentication** screen has the same button, so click **Skip for now** there as well.

The Claude Console goes ahead and creates the app, and you return to fill in both screens' settings afterward. In the meantime, the app's page shows a warning that tells you what to set up next.